Kenji is designing a booking app for a photography studio that holds client consultations on Zoom. His plan is to switch on notifications the moment each call begins and to register a fresh listener for every booking.

Both ideas rest on a wrong picture of Zoom webhooks, according to the event-subscription guide in the partner-built Zoom plugin for Claude. Webhooks, the HTTP events Zoom sends to a developer's endpoint, are configured at app creation time, not enabled dynamically when a meeting starts. The guide describes this as a one-time setup in the Marketplace portal: choose events such as `meeting.started` and `meeting.ended`, provide the endpoint URL, and get the webhook secret token.

A subscription per meeting is also unnecessary, since one subscription receives events for all meetings in the account. Kenji sets it up once and has his handler filter by meeting ID to match events to bookings.